Hana works at a game studio whose code isn't stored in git. She watched a friend run two Claude Code sessions side by side, each editing its own copy of a project, and she assumed her studio's choice of version control ruled that out.

What her friend used was Claude Code's worktree support. A git worktree is a separate working directory with its own files and branch, and giving each session its own worktree stops parallel edits from colliding.

Hana can still use the feature. For version control systems other than git, Claude Code lets you configure hooks that replace the git logic. Her route to isolated parallel sessions is therefore to set up those hooks for her studio's system instead of relying on the git-based behavior.